**Keeping scheduled runs away from certain branches**

To stop a Claude Code cloud scheduled task from pushing to a branch, first work out which credentials its push is judged by. Self-hosted runs using git credentials supplied by your deployment are judged by those. Runs on Anthropic-managed infrastructure, along with self-hosted runs going through Anthropic's git proxy, are judged by the GitHub access you connected, and any restriction that access may bypass will let the push through. The restriction itself is set on GitHub, using branch protection rules or rulesets. Cloud scheduled tasks, formerly routines, are in research preview.